**How should I structure the messages that go between my Zoom App's main client and meeting instances once there are several kinds?**

Define one consistent format, as the zoom-apps-sdk skill in the Zoom plugin (Anthropic's knowledge-work-plugins repository) recommends. Its example keeps the type names in a constant object and sends through a helper that adds a timestamp:

```javascript
const MessageType = {
  REQUEST_SETTINGS: 'request-settings',
  SETTINGS: 'settings',
  STATE_UPDATE: 'state-update',
  ACTION: 'action'
};

async function send(type, data = {}) {
  await zoomSdk.postMessage({
    payload: JSON.stringify({ type, data, timestamp: Date.now() })
  });
}
```

A single `onMessage` handler parses `event.payload` and runs a `switch` on `type`: a settings request triggers `send(MessageType.SETTINGS, currentSettings)`, a state update calls `applyState(data)`, and an action calls `handleAction(data)`.